**Our lead agent lists `{"type": "self"}` as a subagent. If one session needs different MCP servers and a different inference region, do overrides cover it?**

For the MCP servers, yes. In Claude Managed Agents (beta), agent configuration overrides sent at session creation can replace the MCP servers of the agent that the session runs and of its `self` copies, the clones that the `self` entry allows. Agents referenced by ID are unaffected and keep their own servers.

Take more care with the region. When an override changes any `inference_geo` pin, the platform repeats its geography check: the agent and every agent it lists must pin the same inference geography, or none may pin one. A mismatch is rejected with a 400 validation error, even though the agent passed the check when it was saved.